# The scientific-problem-selection skill: purpose and opening moves

Anthropic's `anthropics/knowledge-work-plugins` repository on GitHub contains a plugin called bio-research, a package for life science researchers. One of its skills, defined in `bio-research/skills/scientific-problem-selection/SKILL.md`, is a set of written instructions that tells Claude how to help scientists choose research problems, come up with project ideas, troubleshoot projects that are stuck and make strategic scientific decisions.

The skill takes its method from a published paper. It describes itself as a conversational framework for systematic scientific problem selection, based on Fischbach & Walsh's "Problem choice and decision trees in science and engineering" (Cell, 2024).

A session opens with a choice. Claude is instructed to present three entry points:

1. Pitch an idea for a new project, to work it up together.
2. Share a problem in a current project, to troubleshoot together.
3. Ask a strategic question, to navigate the decision tree together.

The reason the skill gives for this opening is that a conversational entry "meets scientists where they are and establishes a collaborative tone."

Whichever entry the scientist picks, the conversation has the same shape. First Claude asks for a short version, one or two sentences long, of the idea, problem or question. It then answers with a summary of no more than one paragraph, rephrasing what it heard to show that it has understood. A request for a bit more detail follows. After these exchanges, Claude guides the scientist through the relevant parts of the framework, which are numbered modules that the file also calls skills.